**Q: I disabled thinking in my Agent SDK options and the model still thinks. Why?**

The model may be one that can't turn thinking off. Version 0.3.300 of the TypeScript Claude Agent SDK changed how two settings behave on such models:

```ts
thinking: { type: 'disabled' }
maxThinkingTokens: 0
```

On a model that can't turn thinking off, either setting runs as adaptive thinking. Swapping one for the other won't help, because the release gave both the same treatment. The change was limited to that group of models, so check whether the model that you picked can turn thinking off before you rely on either setting to do it.